**Where a cut-off content block goes on a resumption beta stream (TypeScript)**

A content block can be cut off before it finishes streaming. In the Anthropic TypeScript SDK, on a beta stream that has `resumption` enabled and uses the `resumption-2026-10-08` beta, such a block leaves the message's `content` and is found under `incomplete_content`. A `contentBlock` handler is not called for it. The `MessageStream` reports it as a `BetaIncompleteContentBlock` through a separate event, available only on beta streams, named `incompleteContentBlock`.

```ts
// stream is a beta MessageStream with resumption enabled
stream.on('incompleteContentBlock', (content) => {
  console.log(content);
});
```